`update_payroll` is the Gusto tool that the payroll-prep skill in Anthropic's small-business plugin uses to write approved hours into an unprocessed payroll. According to the skill, its values replace what is already there rather than adding to it. Claude is therefore told never to send a delta (the change alone). It reads the current figure with `get_payroll`, computes the new total, shows the owner both the old and new numbers, and sends the total. The skill's example is "give Maria five more hours", displayed to the owner first as "40 → 45".